**Q: What metric should I put in an upgrade report comparing an old Claude model with its successor? Tokens seem the most objective.**

Report cost per solved task. Identical text takes about 30% more tokens on Claude 4.7 and later models, so a per-token comparison makes them look more expensive by construction.

On the better metric, Anthropic's coding benchmarks showed no upgrade within a model family solving fewer tasks, and most upgrades cost less per solved task. Exceptions exist: on SWE-bench Pro problems, Claude Opus 5 cost more per solved task than Claude Opus 4.8 and solved more, as did Claude Fable 5.2 at `high` effort against Claude Fable 5.1. Show the score next to the cost so such cases are visible.